A freelance consultant has a notebook idea she likes, but her pitch is one vague sentence. She wants a structure that gives maintainers enough to judge it. The Issue & Contribution Guidelines for Claude Cookbooks (anthropics/claude-cookbooks on GitHub) describe a strong cookbook proposal in five parts:

1. **Problem statement**: what problem it solves for users.
2. **Claude capabilities**: which API/SDK features it demonstrates.
3. **Learning objectives**: what users will learn.
4. **Outline**: the high-level structure of the proposed notebook.
5. **Differentiation**: how it differs from existing cookbooks.

She can use these five as headings in her issue and answer each one. The detail matters because the same guidelines say proposals without concrete implementation plans are generally not accepted.